**Three ways to diagnose a GoHighLevel workflow, compared**

The Claude marketplace listing for Workflow Builder for GoHighLevel says the plugin lets users see what their GoHighLevel automations do in plain words, find mistakes before customers do, and turn a simple description into a ready workflow. Three of its skills investigate problems, and each looks at something different.

| Skill | What it examines | What it reports |
|---|---|---|
| `audit-automation` | The workflow itself | Mistakes, with the fix for each |
| `check-automation-results` | How the workflow performs | How many people entered, finished, replied or left; which steps fail and why |
| `trace-contact` | One person | Why that person was missed, got stuck or left |

The `audit-automation` skill checks a workflow for errors. The examples in its description are a missing stop after someone replies, double messages, texts sent at night, missing consent, gaps and dead ends.

By contrast, `check-automation-results` deals in counts of people. It suits a question such as how many people a workflow reached, and it names the failing steps along with the reason they fail.

The narrowest of the three is `trace-contact`, which follows an individual case. It finds out why one person did not get a message from a workflow, never entered the workflow, got stuck in it or left it. A customer who did not receive an expected text is the kind of case it is written for.